Having moved from writing specs to writing and shipping code himself, a former product manager finds that charts alone no longer help; he wants to be told what to change. Pendo built Novus, which runs on Claude Managed Agents, for people like him. Zain Lakhani, Pendo's Chief AI Officer, said its users used to be product managers looking at dashboards and are now "product engineers" shipping code. He said most of what Pendo now builds detects what is going on inside an application and cross-references it with the codebase to suggest fixes. His sample case is seeing a drop-off in a funnel, looking at the code, and reporting: "This button is positioned below the fold. There's a lot of drop-off here. Here's a fix."